**Comparison: with and without a listener in the Zoom Windows Meeting SDK**

An event listener is an object that an app passes to a controller's `SetEvent()` method so that the Zoom Windows Meeting SDK can call it when something happens. The architecture guide in the partner-built Zoom plugin (Anthropic's knowledge-work-plugins repository), based on SDK v6.7.2.26830, says that some features work without one. Chat shows both sides.

**Sending only.** An app that sends messages and does not receive them can skip `SetEvent()` on `IMeetingChatController`:

```cpp
IMeetingChatController* chatCtrl = meetingService->GetMeetingChatController();
chatCtrl->SendChatTo(L"everyone", L"Hello");
```

**Sending and responding.** The guide's advanced bot answers chat commands, so it registers a listener before it speaks:

```cpp
chatCtrl->SetEvent(new ChatCommandListener());
chatCtrl->SendChatTo(L"everyone", L"Bot is ready!");
```

**Listening only.** Two controllers in the same bot get a listener and no other call. A `ParticipantsEventListener` on `IMeetingParticipantsController` tracks people joining and leaving. A `VideoEventListener` goes on the `IMeetingVideoController` returned by `GetMeetingVideoController()`. The bot keeps its video off with no further code there, because, according to the guide, joining with `isVideoOff = true` leaves video off by default.

Using listeners adds a requirement. Callbacks need a Windows message loop, and the guide names a forgotten loop as the cause when `SetEvent()` seems to do nothing.

The interfaces that a listener inherits are declared in the feature headers under `SDK/x64/h/meeting_service_components/`. The full set of controllers appears in `SDK/x64/h/meeting_service_interface.h`, lines 1103-1314.